`content`, `usage` and `stop_reason` are three parts of a non-streaming Claude Messages API response that a raw HTTP client reads. The first, `content`, is an array of blocks, each labeled with a `type` such as `"text"`. The second, `usage`, is an object containing `input_tokens` and `output_tokens`. The third, `stop_reason`, sits at the top level of the JSON, so its `jq` path is simply `.stop_reason`, while the token counts need the longer paths `.usage.input_tokens` and `.usage.output_tokens`.